Suppose a publishing pipeline tries to create a plugin through the Claude Enterprise Plugins API and the name is already held in the marketplace. The existing plugin could be another person's work, so check it before adding versions. Call `GET /v1/organizations/plugins/{plugin_id}` with the ID from `error.details.plugin_id` and look at `created_by`; a `null` there means that no creator was recorded. Upload versions to that plugin only when it is your intended target. If it is not, or the error gave no ID, upload under another name. This conflict has status `409` and the error code `plugin_name_taken`.